A legacy `.xls`, `.ppt` or `.doc` file, or a Purview-encrypted package, can be refused as an attachment in the Claude Office add-in because the add-in is unable to read its label. Converting the legacy formats is required if they have to be uploaded. The refusal is fail-closed behavior, meaning an unreadable label is treated as a reason to block, and it applies whenever at least one `access_policies` statement has the resource type `uploaded_file`.